Sessions and credentials that an MCP server or gateway issued in exchange for your agent tokens have to be revoked when the signing key of self-hosted Claude Managed Agents leaks. Revocation comes after the owner has fetched or pasted the new key set and verified that no instance retains the leaked key, which is honored until that set arrives. Your own servers need verification too. After the restart, each one should log the ID of the replacement key, and the name to look for is `signing_key_id`.